**Can I tell which Claude model answered each turn of a local Cowork session using the Compliance API, or is that recorded only per session?**

It is recorded on each message. In a local session transcript (Claude Enterprise only), every message has a `role` of `user` or `assistant`, a `content` array of `text`, `tool_use` and `tool_result` blocks, and a `model`. On an assistant turn captured from the Claude API, `model` names the model that served it, for example `"claude-opus-5-6"`.

Expect `null` in two places: on user messages, and on any assistant message whose `provenance` (the field describing how content was captured) is set. Client-asserted history and synthetic markers were not produced by a model, and the serving model is unknown for unavailable content.